A biomedical engineer planning a study of a wearable monitor asks which agency records about similar products and product types belong in her protocol's citations. The clinical trial protocol skill in Anthropic's life-sciences GitHub repository answers with category C of Section 11 (References), device-specific references. It calls for 5-10 entries and applies only if the intervention is a device.

Four kinds of FDA record are listed. One is the predicate device's 510(k) Summary, cited with its K number. Another is the De Novo Classification Order, cited with its DEN number. The third is the device classification with its product code, and the fourth is Class II Special Controls Guidance for the device type. The first template reads:

```
FDA. [Predicate Device] 510(k) Summary. K[number]. [Date]. Available at: https://www.accessdata.fda.gov/...
```

Claude is told to generate these entries in Step 4 of the skill.